IDE Risk Determination is Step 2A.4 of the research reference in the clinical-trial-protocol skill, which Anthropic publishes in the anthropics/healthcare repository. IDE stands for Investigational Device Exemption. The step applies to all device pathways and tells Claude to assess whether a device is Significant Risk (SR) or Non-Significant Risk (NSR) per 21 CFR 812.3(m). Claude is to document its rationale, citing the specific 21 CFR 812.3(m) criteria and including a precedent analysis. The skill's README warns that its output is preliminary and is not an official FDA or IRB determination.